Getting from valuation work to a finished, branded pitch deck is the job that one Claude marketplace plugin claims to cover end to end. The work it names as starting points is comps (comparable company analyses), precedents (precedent transactions) and LBO (leveraged buyout) analysis. That plugin is called Pitch Agent, and its marketplace page is claude.com/marketplace/plugins/pitch-agent.